**How do I know two Claude model IDs are both "Opus"?**

*First week with the Claude API. I want a dropdown with models sorted under headings. Is there an official grouping, or do people read it off the name?*

There is an official grouping, called the model line. The Models API added a `line` field on October 1, 2026, and `GET /v1/models` and `GET /v1/models/{model_id}` began returning the line that each model belongs to. Claude Opus 4.5 and Claude Opus 4.6, for instance, both report `opus`, so they would land under the same heading.

Group on `line` rather than parsing model IDs. Handle one special case in your dropdown: `line` is `null` for a model that belongs to no line, so those models need their own heading or some other treatment.